Some teams want an agent service where the bill comes from AWS and where AWS IAM decides who has access. An option with those properties has been available since December 1, 2026, and AWS operates it too. That option is the Amazon Bedrock version of Claude Managed Agents, which was released as a beta.